Once a file has been uploaded to the Claude API, its ID is what a message uses to refer to it. With the beta Anthropic Rust SDK, keep the value that the upload call returns, because `file.id` holds that identifier. The last line below turns the ID into a document block for use in a message, through `DocumentBlockParam::from_file_id()`:

```rust
let upload = Upload::from_bytes("Crabs walk sideways.", "notes.txt").content_type("text/plain");
let file = client.files().upload(upload).await?;
let document = DocumentBlockParam::from_file_id(&file.id);
```